**Q: My MCP client keeps polling the server to see if anything changed, and it feels wasteful. Is anyone working on a proper push mechanism?**

Yes. The charter of the Model Context Protocol (MCP) Tasks and Events Working Group describes your situation: clients learn about server-side updates either by polling or by holding an SSE connection open. The charter says the group will specify a standardized callback mechanism, described as webhooks or similar, that lets servers push notifications when new data is available. It also commits to defined ordering guarantees that hold across all transports. The charter states this as the group's goal and leaves the exact form open, so "webhooks or similar" is as specific as that mission statement gets.